A support analyst at a webinar reseller notices that a handful of meetings never moved past their first status. The notifications that should have updated them arrived late or not at all. She asks the developers how those records are ever supposed to correct themselves.

The Zoom plugin's High-Volume Meeting Platform pattern treats the Zoom REST API as the place to recover from this. Its core rule is "Reconcile state from REST when event delivery is delayed or incomplete." The concrete fallback for missing lifecycle events is a scheduled reconciliation poller that repairs the projection, meaning the meeting state that Projection Workers build from events in the Meeting State Store. Because the poller runs on a schedule, the repair does not wait for the missing webhook. The Reconciliation Poller belongs to the recovery part of the architecture in this partner-built Claude plugin.